**Code execution tool: a sandbox you don't operate**

The code execution tool runs Python and Bash code inside a sandboxed container so that Claude can analyze data and generate files. It is a server tool in the Claude API, named `code_execution`, which means that Anthropic's infrastructure does the running and your application contains no handler for it. You see results directly, unless Claude calls it in the same group of parallel tool calls as one of your client tools (tools that your application executes).